Loading a plugin for just one Claude Code session is done with the `--plugin-dir` flag, and `claude plugin validate` checks the plugin beforehand. Both commands below are run from the `claude-code/mods` folder of a fresh clone:

```bash
git clone https://github.com/anthropics/claude-code-playground.git
cd claude-code-playground/claude-code/mods
```

```bash
claude plugin validate ./token-weather
claude --plugin-dir ./token-weather
```

On Claude Code 2.1.287 or later, in a terminal, the session that opens shows a context-window forecast above the prompt. That forecast comes from the Token Weather mod.